**My tool argument is a boolean, and my language prints it as `True`. What should the MCP header contain?**

Lowercase `true`. Under SEP-2243, the Final Model Context Protocol proposal created 2026-02-04 for Streamable HTTP headers, type conversion is the first step a client performs before mirroring a parameter into an `Mcp-Param-{Name}` header:

* A `string` is used as-is.
* An `integer` becomes its decimal string, for example `42` or `-7`.
* A `boolean` becomes lowercase `"true"` or `"false"`.

Those are the only types that the `x-mcp-header` annotation, which marks a parameter for mirroring, may be applied to; `number` is not permitted. The resulting string still goes through the checks that decide whether it needs Base64. The current MCP specification takes precedence over the SEP if they differ.